Skills attached to an agent are downloaded into `{workdir}/skills/<name>/` of a self-hosted Claude Managed Agents sandbox, and this happens before tool calls begin. With a working directory of `/workspace`, a skill named `invoices` ends up in `/workspace/skills/invoices/`. The SDK helper `AgentToolContext` handles the download when it receives both `client` and `session_id`. Files fetched by the `ant` CLI or the SDK are marked executable automatically, and setting permissions falls to you only if you implement the download yourself.